Priya maintains a set of instruction files for an agent that runs inside a locked-down sandbox, and she is writing a short note for her team on when each file should come into play. One of them deals with blocked network requests, and she wants its trigger conditions exactly right.

That file is the `openshell-policy-advisor` skill, a SKILL.md titled "OpenShell Policy Advisor" in the anthropics/claude-quickstarts repository. Its front matter gives the conditions:

```
---
name: openshell-policy-advisor
description: Use when an OpenShell sandbox returns policy_denied, mentions policy.local, or needs a narrow network policy proposal.
---
```

Priya's note therefore lists three cases. The NVIDIA OpenShell sandbox returns `policy_denied`, the sandbox mentions `policy.local`, or a narrow network policy proposal is needed. The address `policy.local` is where the skill sends the agent to inspect the current policy and submit proposals.